A status label reading "Thinking" is easy to drive from a Claude Managed Agents stream, while a panel showing the reasoning itself is not possible this way. The live-preview opt-in yields one `event_start` when thinking begins. No text deltas follow it, and the buffered event that closes the preview is empty of thinking content. To get this signal, a client adds `agent.thinking` as a value of the `event_deltas[]` query parameter.